`user_ids` is an optional List of String argument on the `anthropic_beta_effective_spend_limits` data source of the Anthropic Terraform provider (public beta). It restricts the report of effective spend limits to the listed members, each identified by a tagged user ID of the form `user_...`. The list may hold at most 100 entries, and an empty list matches nothing.

```hcl
data "anthropic_beta_effective_spend_limits" "selected" {
  user_ids = ["user_..."]
}
```